Eight consecutive blocks is the default allowance for a Claude Code Stop or SubagentStop hook that keeps a turn from finishing. Beyond that, the hook is overridden and Claude Code ends the turn regardless. A hook with a legitimate need for more rounds should get a higher maximum, and the limit can also be removed entirely with a value of `0`. Both changes go through the environment variable `CLAUDE_CODE_STOP_HOOK_BLOCK_CAP`. This settings file removes the cap:

```json
{
  "env": {
    "CLAUDE_CODE_STOP_HOOK_BLOCK_CAP": "0"
  }
}
```